Two versions of the brand guidelines are circulating at a software company, and an operations lead needs to know which one is current and what each was built from. Guidelines that follow the template in Tribe AI's Brand Voice plugin for Claude Cowork open with a Generation Metadata block that records this:

```
- Created: [date]
- Version: [N] (incremented from previous if updating)
- Replaces: [previous version date, if applicable]
- Sources: [list of documents and/or conversations analyzed]
- Documents processed: [N]
- Conversations analyzed: [N]
- Discovery report used: [Yes/No]
- Overall confidence: [High/Medium/Low]
```

Because the version number goes up by increment on each update, the higher number marks the newer document, and the Replaces line names the date of the version it supersedes. The source list, the two counts and the overall confidence rating show him how much material stands behind each one.